A quality clerk can account for 660 possibly bad parts but knows more may exist that cannot be counted. The complaint email that started everything also never says how many defective pieces were actually found. She wonders what belongs in the two number fields.

The `ncr-writeup` skill, part of Anthropic's Claude for Manufacturing plugin, has a rule for each field of the nonconformance report (NCR). When a widened suspect quantity is still only what can be counted, it is a floor. Claude is told to set `qty_suspect_is_minimum` and to write "at least 660" everywhere the number is printed. When the finding's record holds no count of parts found, `qty_found` is null and `qty_found_reason` accompanies it. A number is never filled in. Her report would say "at least 660" suspect and explain why the found count is empty.